# One product, three prompts: tuning a supplier-management app on Claude Sonnet 5

Consider an app that makes three kinds of Claude Sonnet 5 calls. Each kind benefits from a different adjustment.

## Call 1: pulling fields from supplier quotes

This step is structured extraction, which means turning free text into fixed fields. It suits Claude Sonnet 5, whose literal interpretation of prompts produces precise output. The model generally performs better here, as it does in pipelines that need predictable behavior and in API use cases with carefully tuned prompts.

The same trait sets a requirement. Claude Sonnet 5 does not generalize a rule about one item to its neighbors, and it does not guess at unstated requests, especially at lower effort levels. A rule written about the first quote needs its reach stated:

```text
Write the delivery date as year-month-day for every quote in the batch, not just the first one.
```

## Call 2: checking suppliers on the web

This step is agentic search. If the model skips its web search tools, run it at `high` or `xhigh` effort, since those settings show substantially more tool usage in agentic search and coding. Then use the prompt to explain why searching matters for this task and how the model should go about it.

## Call 3: replying to buyers

The app has a friendly, recognizable voice. Prose style in long-form writing might shift with any new model, so the existing style prompt deserves a fresh test against Claude Sonnet 5's baseline. For a warmer, more conversational result, add:

```text
Use a warm, collaborative tone. Acknowledge the user's framing before answering.
```

## Summary

| Call | Adjustment on Claude Sonnet 5 |
|---|---|
| Extraction | State the scope of each rule |
| Search | Raise effort; say when, why, and how to use tools |
| Replies | Retest the voice; request warmth explicitly |